# Code review: adding team skills for Claude Code

The pull request adds four project skills, each a folder whose name becomes its slash command:

```text
.claude/skills/ship/SKILL.md
.claude/skills/steward/SKILL.md
.claude/skills/doctor/SKILL.md
.claude/skills/lint/SKILL.md
```

**`ship` and `steward`: please rename.** Wherever `/ship` is available, Claude Code doesn't load a skill or command of ours named `ship`, `ship-local` or `steward`. The bundled `/ship` or `/steward` runs in its place. Switching to `ship-local` or to a file in `.claude/commands/` hits the same rule. A name such as `release-web` avoids it.

**`doctor`: works, with one correction.** Bundled skills are the prompt-based skills included with Claude Code. An enterprise, personal or project skill replaces a bundled skill of the same name unless the name is reserved, so `/doctor` will run our version. The PR description says that `/checkup` will run it too, which is wrong: that alias still starts the bundled skill. To test, open a local terminal session and run `/skills`. Bundled skills aren't listed there, so seeing `doctor` confirms that ours loaded.

**`lint`: approved.** You asked whether this collides with the `lint` skill in the plugin some of us have enabled. It doesn't. Plugin skills are namespaced as `/plugin-name:skill-name`, so both load. Ours answers to `/lint`, and the plugin's answers to its plugin name followed by `:lint`. The same holds when the other skill is an enterprise, personal, nested or added-directory skill.

Requesting changes for the two reserved names and the description.